Time estimates from Claude Opus 5.6 usually assume that the model itself performs the work, so a prompt should state it when people will be the ones doing it. This is one of several behaviors to consider during a prompt review. Set beside Claude Opus 5.5, Claude Opus 5.6 also writes more concisely, can read more on research tasks, and can begin calling tools before stating a plan.